**Running long jobs as Claude tools from Go**

Suppose a Go service exposes a test-suite tool that takes minutes. With async tools on the Claude Messages API, it starts the job, replies right away, and sends the outcome when the job ends. The immediate reply is an `anthropic.ToolResultBlockParam` with `Status: anthropic.ToolResultBlockParamStatusRunning`.

The request must also declare the tool Claude uses to wait. Capped at 600 seconds per wait, the `tools` entry looks like this:

```go
{OfWaitTool20261101: &anthropic.WaitTool20261101Param{MaxWaitSeconds: anthropic.Int(600)}}
```

Raising the retry count to 10 happens at construction, through `anthropic.NewClient(option.WithMaxRetries(10))`.